A company may want Claude to produce documents under its brand guidelines, an organization may want data analyzed through its own workflows, and an individual may want personal tasks automated. Each case calls for doing one specific job in a repeatable way. Anthropic's mechanism for this is a folder containing instructions, scripts and resources, which Claude loads dynamically so that it performs better on the specialized task. Such a folder is called a skill.